Beatriz reviews her department's regulatory memos before they go to the business. She needs to trace each statement to an exact provision, and she wants to know which provisions may still change meaning.

The reg-gap-analysis skill, in the ai-governance-legal plugin of Anthropic's claude-for-legal repository, gives Claude three instructions that serve a reviewer like her. Regulatory text is to be cited with pinpoint references, meaning the specific provision and not just the law's name. Provisions subject to ongoing interpretation, delegated acts, or pending rulemaking are to be flagged. Currency is to be verified before advising.

The skill states its reason: the AI regulatory landscape changes quickly. Beatriz still does the final check. In this plugin a lawyer reviews, verifies and decides, and citations are tagged by source to show which came from a research tool and which need checking.